**Design note: describing Claude Cowork to an Enterprise organization**

*Purpose.* This note proposes how to introduce Claude Cowork in a short internal briefing at a company on the Enterprise plan. It sorts the points by the question each one answers.

*What is it?* Open with the Claude Help Center's own description: Cowork is for collaborating with Claude on shared workspaces and long-running tasks. That sentence tells readers what kind of work to bring to it.

*Can we use it?* Yes. Enterprise is one of the plans on which Claude Cowork can be used, and Team is another. The same briefing would therefore serve a group on the Team plan.

*What can it do?* Two capabilities are worth naming by their exact terms, so that readers recognize them later. First, Cowork supports live artifacts. Second, a user in Cowork can let Claude use their computer. The wording of the second point should be preserved, because it makes the user the one who lets Claude do this.

*How can we observe it?* Monitoring of Claude Cowork activity is possible with OpenTelemetry. Place this point directly after the capabilities, since a reader who has just learned that Claude can be allowed to use a computer may next ask how Cowork activity is watched.

*Proposed order.* The briefing runs from the description to plan availability, then to live artifacts and computer use, and ends with OpenTelemetry monitoring.